**What does "canonical JSON" mean for Access Transparency log leaves? Do I have to worry about number formatting?**

Number formatting never comes up, because a leaf contains no numbers anywhere. Even the integer `transparency_log_leaf_index` on the served event is left out.

For this beta log in the Claude Compliance API, canonical JSON follows RFC 8785 and comes down to three things: object keys are sorted, insignificant whitespace is absent, and string escaping is minimal. Sorting applies inside nested objects as well. A served actor of `{ "type": "anthropic_actor", "email_address": null }` turns into:

```json
{"email_address":null,"type":"anthropic_actor"}
```

For escaping, a value such as `Trust & Safety` in `accessor_department` keeps its literal ampersand, so check that your serializer doesn't escape it.